**Decision guide: handing work off in Claude Code**

Claude Code has several ways to run work outside your main back-and-forth conversation. The size of the job and who starts it usually decide the choice.

**The job is wide, such as a codebase-wide audit or a large migration.** Choose a dynamic workflow, a script that runs many subagents at once. You describe the task and Claude writes the script. It then runs in the background, so you keep working in the meantime.

**The job is a side task that depends on what has already been discussed.** Choose a fork, which is a copy of the conversation so far that takes on separate work. Decide next where the outcome should land. A fork that runs as a subagent returns its result to your conversation. A fork can instead run as a separate session.

**The job is started by CI, a script, or a pipe.** Choose non-interactive mode, formerly called headless mode. It executes a single prompt and exits without showing an interactive prompt. Invoke it with `-p` or `--print`:

```bash
claude -p "Summarize the failing tests"
```

Claude Code still saves such a run as a resumable session. Pass `--no-session-persistence` when you don't want it saved. If the caller is a Python or TypeScript program, the Agent SDK is the equivalent of this mode.

**The job is one you once sent through Dispatch.** Dispatch is retired, so leave it out of new plans. It was the feature that started Claude Code sessions in the Desktop app from tasks you sent from your phone.